# Worked example: comparing a decoded JWT with a federation rule

A workload calling the Claude API through Workload Identity Federation keeps failing to exchange its identity provider's JWT for an Anthropic token. The engineer decides to debug from the token and decodes its payload:

```bash
jq -rR 'split(".")[1] | gsub("-";"+") | gsub("_";"/") | @base64d | fromjson' <<< "$JWT"
```

The relevant part of the output is:

```json
{
  "iss": "https://idp.example.com",
  "aud": ["billing", "claude-workloads"],
  "sub": "Batch:nightly",
  "env": "prod"
}
```

The federation rule, which lists what a token must contain, has `audience` set to `claude-workloads`, `subject_prefix` set to `batch:*`, and a `claims` map requiring `env` to be `prod`. The registered `issuer_url` is `https://idp.example.com`, and the issuer's `jwks.type` is `explicit_url`.

The recommended order is `iss`, `aud`, `sub` with `claims`, the time claims, and then key reachability.

**`iss` passes.** It must equal `issuer_url` in every byte, scheme, port and trailing slash included, and here it does. In `explicit_url` mode (`{ "type": "explicit_url", "url": "https://..." }`), this string comparison is the only use of `issuer_url`. Anthropic never connects to it and fetches the JWKS, the public key set, from `url`. That design fits a provider with no discovery document, or with internal-only discovery and a public JWKS.

**`aud` passes.** For an array, one exactly matching element is required, and `claude-workloads` is present.

**`sub` fails.** The trailing `*` turns `batch:*` into a prefix match, but the comparison is case-sensitive, so `Batch:nightly` is rejected. The `claims` check is satisfied, since the top-level `env` claim equals `prod`.

Changing `subject_prefix` to `Batch:*` removes the mismatch. The time claims and the JWKS URL remain to be checked if the exchange still fails.